Developers receiving Zoom media through RTMS have two ways to cover its lifecycle, meaning the sequence of signaling and media connections, handshakes, heartbeats and cleanup. One is to write all of it by hand, the manual WebSocket approach, for which the Zoom plugin for Claude points to a guide with "Full implementation code". The other is to let a library do the work: the plugin's RTMS lifecycle document says of its SDK Quickstart link that the "SDK handles all this automatically". That library is the RTMS SDK.